When a response from the Claude API stops because it reached a limit, a TypeScript application can have it continued. The way to do this is to send the beta `resumption-2026-10-08` and turn on `resumption`. To set the length of time the server spends working on a request, use `server_timeout_minutes`. Support for both arrived in the Anthropic TypeScript SDK on 2026-12-22, with version 1.25.0.